Signed contracts trickle into Ravi's folder all week, and a phone reminder tells him to process them before he leaves. On busy days he forgets, and the backlog surfaces at close.

A scheduled task in Claude Cowork runs the intake for him. He can ask Claude to set one up or open Scheduled in the sidebar. It uses his customized contract-to-ledger skill, which he saved earlier to extract ASC 606 fields with his own field list and policy memo. His request reads:

```
Set up a scheduled task for every weekday at 5pm: run the contract-to-ledger skill on any executed contract added to Revenue/Intake since the last run, append to the intake sheet, and post the exception list to #revenue-ops.
```

The skill then watches the executed-contracts folder. Each weekday at 5pm it processes new arrivals, appends them to the intake sheet and posts the exceptions to #revenue-ops.